Access to MCP tunnels in Claude Enterprise comes through the Anthropic account team, and research preview access doesn't carry over. An organization without access can tell from the page of its research preview tunnel in **Organization settings > Tunnels**: there is no **Connect tokens** section and no banner. The action for this starting point is to request access from the account team and then look at the tunnel's page again.